**Letting Claude Tag through a source-IP restriction**

Suppose a data warehouse accepts connections only from approved source addresses, and an admin wants Claude Tag to reach it from an Anthropic-hosted environment. The warehouse's allowlist has to include the addresses that Claude's requests come from. The same step applies to an IP-restricted internal API or to a GitHub organization with an IP allow list. Whoever writes the rule should look up the values at that moment on Anthropic's list of outbound IP addresses.